# Troubleshooting two effort errors that mention disabled thinking

The Claude API has two similar 400 `invalid_request_error` messages about `output_config.effort`, the setting for effort level. Both appear while thinking is off, meaning `thinking.type` is `"disabled"` or, on Claude Sonnet 5.5, `"between_tools"`. The opening of the message tells them apart.

## The message starts with `messages.{i}`

```text
messages.{i}: output_config.effort '{level}' differs from the '{current}' in effort before it; effort cannot change when thinking is disabled on this model. Use effort '{current}', or enable thinking.
```

The exact live wording reads as follows:

```text
messages.{i}: output_config.effort '{level}' differs from the '{current}' in effect before it; effort cannot change when thinking is disabled on this model. Use effort '{current}', or enable thinking.
```

**Cause:** A per-message effort change, which sets effort partway through a conversation, asks for a level other than the one already in force.

**Fix:** Delete the change so that effort remains at `{current}`, or switch the request to adaptive thinking.

## The message starts with `output_config.effort`

```text
output_config.effort '{level}' is not supported when thinking is disabled on this model. Use effort 'high' or below, or enable thinking.
```

**Cause:** The request asks Claude Opus 5, Claude Sonnet 5.5 or Claude Haiku 5.5 for `xhigh` or `max` effort with thinking off.

**Fix:** Set effort to `high`, or switch to adaptive thinking.

In both messages, "enable thinking" refers to adaptive thinking, which a request selects by leaving out `thinking` or sending `{"type": "adaptive"}`.